**PostHog plugin: installation and authentication**

The PostHog plugin for Claude Code is set up in two steps. First, it is installed with this command:

```
claude plugin install posthog
```

Second, the user authenticates via OAuth with the `/mcp` command:

```
/mcp
```

After both steps, the plugin's marketplace listing suggests trying prompts such as "Show me my feature flags" or "What errors happened in the last 24 hours?"